**Q: I shipped a tiny MDM profile with just the download restriction, and now people say WSL sessions don't work and shell commands have no network. How can one key do that?**

In Claude Desktop on 3P, `remoteFileDownloads` (the key that limits downloads from an SSH host or WSL in Code, since version 5.1231.0) marks the device as managed when it is set alone in an MDM profile. That has two consequences.

WSL sessions then need `disableWslSessions` set to `false` machine-wide. Shell commands can also lose network access until the user lists hosts in Setup. Be careful about fixing the network problem by adding `allowedEgressHosts` to the same profile, because doing so would replace the user's configuration.